A team running an inventory-counting agent restored an older database, and now Helm fails while every server looks healthy. They suspect a key that is newer than the backup.

Self-hosted Claude Managed Agents on Kubernetes lets them confirm this before deleting anything. In a second terminal they set `$server` to the server Deployment's name. They rerun the server's `helm upgrade` and read the environment Job's log while Helm waits:

```bash
server=$(kubectl -n cma-server get deployment -l anthropic.com/role=server -o jsonpath='{.items[*].metadata.name}')
kubectl -n cma-server logs job/$server-environment-<environment-name>
```

The environment name comes from `environments` in the server values file. When the log says `Secret {namespace}/{name} records key {key}`, they remove that Secret:

```bash
kubectl -n <namespace> delete secret <name>
```

One more `helm upgrade` recreates the Secret with a new environment key. If the log shows a different error, the Secret stays and that error is what they fix.